A small online shop written in PHP 8 has Claude turn supplier emails into product records. The developer maintains a hand-written JSON schema array beside each class, and the two keep falling out of step.

The Claude PHP SDK infers the schema for structured outputs from native PHP 8 property types. `string` maps to `"string"`, `int` to `"integer"`, `float` to `"number"`, `bool` to `"boolean"` and `array` to `"array"`. A property typed as a class that implements `StructuredOutputModel` becomes a nested object.

```php
use Anthropic\Lib\Concerns\StructuredOutputModelTrait;
use Anthropic\Lib\Contracts\StructuredOutputModel;

class Supplier implements StructuredOutputModel
{
    use StructuredOutputModelTrait;
    public string $name;
}

class Product implements StructuredOutputModel
{
    use StructuredOutputModelTrait;
    public string $title;
    public int $stock;
    public float $price;
    public bool $onSale;
    public Supplier $supplier;
}
```

In `Product`, `$stock` is an `"integer"`, `$price` is a `"number"`, and `$supplier` is a nested object containing `name`.